While writing a handover note for her nonprofit's new finance lead, Adaeze describes how to move the organization's Claude Team plan from paying monthly to paying yearly. Her draft covers only the route through the Billing settings, and she wants to know whether a second way in exists.

It does: the /upgrade page. An Owner or Primary Owner of a Claude Team plan with a monthly subscription can go to /upgrade and click the "Switch to Annual plan" button to move to annual billing. The label differs slightly from the one in the Billing settings, where the button reads "Switch to Annual". Both routes lead to a confirmation screen that shows the total cost of the upgrade. Adaeze adds /upgrade to her note, along with a line saying that the switch is made by an Owner or Primary Owner.